Planning next month's budget, a product manager wants to know what a teammate's spending cap will fall back to once an automatic increase is undone.

The `anthropic_beta_effective_spend_limits` data source in the Anthropic Terraform provider (public beta) answers this in `items.auto_raise.reverts_to`, which says what the revert of an automatic raise does. It has two variants.

The `amount` variant restores the member's earlier per-user amount. Its nested `amount` attribute is the per-user limit the member had before the raise, written as a non-negative integer decimal string in the minor unit of the limit's `currency`.

The `inherited` variant removes this limit, so that an inherited one applies again. It has no attributes of its own, so in that case `reverts_to` gives the manager no figure to read.